**Can I give a Claude Managed Agents agent the computer use tool?**

*I assumed every Anthropic-defined tool worked in Managed Agents. I want my agent to click around a desktop app. Where do I turn on computer use?*

You can't turn it on there, because the computer use tool is not available in Claude Managed Agents. Computer use, which gives Claude screenshot, mouse, and keyboard control of a desktop, is offered through the Messages API. You send requests to `/v1/messages` with the `computer` toolset or tool. Its status depends on the model: it is available for some models and in beta for others. For a model that supports the toolset, the entry in `tools` is:

```json
{"type": "computer_toolset_20260801"}
```

Your application then runs each call Claude makes in an environment you control.